`platform.claude.com/data-controls/compliance` is the Compliance page of the Claude Console, and its **Compliance API** toggle enables the Compliance API for three organization types:

* Standalone Claude Console organizations need an organization admin, and the change is effective immediately.
* Claude Platform on AWS organizations need the Admin role, along with the `UpdateComplianceSettings` IAM action on `Resource: "*"`.
* Claude Models on Google Cloud (Anthropic managed) organizations need the `roles/claude.admin` IAM role and open the Claude Console from the Google Cloud console.